A worker that never returns after its Claude Managed Agents session has ended may be discarding the one event that should stop it. On reconnect, the history from `events.list()` can include the terminal event, which puts its ID in the seen set. When the live stream delivers that event, a line like this TypeScript one skips the exit checks below it:

```ts
if (seenEventIds.has(event.id)) continue // bug: the terminal checks never run
```

Checks for `session.status_terminated`, and for `session.status_idle` with a stop reason other than `requires_action`, have to run on seen events as well. Only the handler belongs inside the dedupe check.